There is no empty-plugin step in the Claude Enterprise Plugins API: the files sent at creation become version one, and that version is what members are served. In the example reply for a freshly created plugin, `latest_version_id` and `served_version_id` hold the same value and `served_version_pinned` is `false`. The reply also shows `organization_installation_preference` as `"available"` with `organization_installation_preference_inherited` set to `true`, meaning the value comes from the marketplace's default. All of this comes back from a single `POST /v1/organizations/plugins`.